A customer reported that a button misbehaves after a swipe, and Hana, a support engineer for a retail app, wants to poke at a real device herself. She doesn't remember command syntax. The run-interactive-session skill in the Kobiton Testing plugin, available in the Claude marketplace, performs interactive testing on Kobiton devices using natural language. It translates what the user intends into CLI (command-line interface) commands. These include WebDriver actions, namely finding elements, typing, clicking and swiping, as well as device operations such as adb shell. Hana can tell Claude in ordinary words to find the button, swipe, and click it, and the skill turns each of those intents into the matching CLI command for the Kobiton device.